A platform engineer has a hook that installs the team's shared skills whenever a Claude Code session begins. She wants those skills usable right away, and she also wants to pick up a skill that she just wrote without quitting and starting over.

Claude Code 2.1.152 covered both needs. The `/reload-skills` command re-scans skill directories without restarting the session:

```
/reload-skills
```

For the automated case, a `SessionStart` hook, which runs as a session starts, can return `reloadSkills: true`. Claude Code then re-scans the skill directories, so skills installed by the hook are available in the same session.

That release gave `SessionStart` hooks one more ability. They can set the session title through `hookSpecificOutput.sessionTitle`, and this works both on startup and on resume. The engineer's hook could use it to name each session after its project.